**Do I have to match OTEL events to transcripts by timestamp?**

*My warehouse has one table of Claude Code telemetry and another of Compliance API records. I assumed the two systems identify people differently, so I was about to write fuzzy time matching.*

There's a better key than time. OpenTelemetry (OTEL) events from Claude Code or Cowork carry the same organization and user identifiers as Compliance API records, so the two datasets can be joined on those values. If telemetry shows a burst of activity from one user, for example, you can use that user's identifier to find the same person's records on the Compliance API side. The shared identifiers are at the organization and user level, so design your join around those two columns.